`stream.accumulated_message.usage.output_tokens` reads the final output token count of a streamed Claude response in the Anthropic Ruby SDK. The chain has three links: `accumulated_message` waits for the stream to end and returns the complete message, `usage` is that message's final usage, and `output_tokens` is the count itself. The value is therefore available only after the stream has finished. If the program also prints text, its `stream.text` loop has to run before this line, because a consumed stream yields no text.

```ruby
stream = client.messages.stream(
  model: :"claude-opus-5-6",
  max_tokens: 64000,
  messages: [{ role: "user", content: "Name three rivers" }]
)
puts stream.accumulated_message.usage.output_tokens
```